# Troubleshooting: a List Deployments request copied to another platform

**Situation.** A curl command that lists Managed Agents (beta) deployments was written for one platform and is being reused on another. The host and the credentials are specific to each platform, so compare the command with the matching form below.

**Claude API.** The host is `api.anthropic.com`, and the API key travels as a bearer token:

```bash
curl https://api.anthropic.com/v1/deployments \
    -H 'anthropic-version: 2026-10-21' \
    -H 'anthropic-beta: managed-agents-2026-04-01' \
    -H "Authorization: Bearer $ANTHROPIC_API_KEY"
```

**Claude Platform on AWS.** Check for a regional host, a SigV4 signature made with AWS credentials, a session token and a workspace header:

```bash
curl https://aws-external-anthropic.$AWS_REGION.api.aws/v1/deployments \
    -H 'anthropic-version: 2026-10-21' \
    -H 'anthropic-beta: managed-agents-2026-04-01' \
    --aws-sigv4 "aws:amz:$AWS_REGION:aws-external-anthropic" \
    --user "$AWS_ACCESS_KEY_ID:$AWS_SECRET_ACCESS_KEY" \
    -H "x-amz-security-token: $AWS_SESSION_TOKEN" \
    -H "anthropic-workspace-id: $ANTHROPIC_AWS_WORKSPACE_ID"
```

**Google Cloud (Anthropic managed).** Check that the project and workspace are in the URL path and that the bearer token comes from `gcloud`:

```bash
curl https://claude.googleapis.com/v1/projects/$ANTHROPIC_GOOGLE_CLOUD_PROJECT/locations/global/workspaces/$ANTHROPIC_GOOGLE_CLOUD_WORKSPACE_ID/invoke/v1/deployments \
    -H 'anthropic-version: 2026-10-21' \
    -H 'anthropic-beta: managed-agents-2026-04-01' \
    -H "Authorization: Bearer $(gcloud auth application-default print-access-token)"
```

**Header check.** The endpoint lists three optional headers: `anthropic-version` and `anthropic-workspace-id`, which are strings, and `anthropic-beta`, which is an array of beta names. All three commands send the same version and beta values. Only the AWS command sends `anthropic-workspace-id`. The Google Cloud command names its workspace in the path, and the Claude API command names none.